Position counting in the Claude API's cache lookback treats runs of tool blocks as single units. The lookback is the 20 positions that a prompt cache breakpoint (`cache_control`) searches backward for an earlier entry. Consecutive `tool_use` blocks take one position together, and consecutive `tool_result` blocks take one as well. Many parallel tool calls in a turn therefore leave the previous entry in range. Long sequential tool loops, or many text or image blocks, can still exceed 20 positions and cause a silent miss.